Going back to ES256 after trying RS256 takes one change in the Claude Console for a Sign in with Claude app (beta). A developer weighing the move to RS256 can also count on two things staying put: `sub` keeps its value, and no refresh token is revoked. The new algorithm covers both sign-ins and refreshes. To reverse it, choose **ES256** in the app's **ID token signing algorithm** setting.